On a laptop with patchy conference Wi-Fi, a developer runs parallel Claude workers over a podcast app's codebase. The connection drops for one worker, and the whole review sits waiting for a reply that never arrives. Anthropic's orchestration mode example, which fans subtasks out to subagents with the Python SDK, bounds every subagent API call with a per-request `timeout`. A dropped connection then degrades that single subagent instead of stalling the run.

```python
REQUEST_TIMEOUT_SECONDS = 600

with client.messages.stream(
    model="claude-opus-5-6",
    max_tokens=64000,
    messages=messages,
    timeout=REQUEST_TIMEOUT_SECONDS,
) as stream:
    response = stream.get_final_message()
```

The 600-second limit covers one API call, and a subagent makes one call per turn of its loop. Shell commands have a separate limit, `BASH_TIMEOUT_SECONDS = 60`. The example's fan-out also catches a subagent's exception and turns it into an error string.